**I copied my prompt files into a scratch folder, edited them there, and diffed inside that folder for my eval variant's patch. Does it matter which paths the diff shows?**

It does. For the claude-api skill's eval report, `change.patch` should be a unified diff of the harness files you edited, cut against the real source paths in your project. Regenerate it so that it names those paths rather than the scratch folder's.

Put one `change.patch` in each non-baseline variant directory, meaning `v1`, `v2` and onward; `baseline` doesn't need one. The report's Harness Changes panel uses the file for its diff view, and a variant without it gets no diff view there. No error warns you of the omission.